A lab technician writes C# tools for her research group. The vendor of a new instrument supplied only a native C++ library, and the clearest worked example she has found of calling such code from C# sits inside documentation about Zoom video. She wonders if it is too Zoom-specific to help.

It is meant for her case too. The Zoom plugin's UI Integration Guide for Zoom Video SDK Windows, in Anthropic's knowledge-work-plugins repository, presents its C++/CLI wrapper patterns as "general C++/CLI wrapping patterns" applicable to any native C++ library, not only to the Zoom Video SDK. A C++/CLI wrapper is a bridge project that exposes native C++ classes to .NET code. The examples use placeholder names such as `ManagedWrapper`, `NativeClass`, `native_sdk.h` and `native_sdk.lib`, which she replaces with the class, header and library names from her vendor.